**Suppose Claude wants to add a new import line without changing anything that's already in the file. Does the text editor tool have to fake that with a replacement?**

It has a separate command for that situation. `insert` adds text at a specific line number, so new content is placed by position. `str_replace` works differently: it takes old text and new text and exchanges one for the other, which suits a fix like correcting an existing statement.

After examining a file or directory, Claude might use either command, so don't assume that a given edit will arrive in one particular form. An application that supports the text editor tool (`str_replace_based_edit_tool`) in the Claude API should be ready to execute both.